An accounting software developer is designing an assistant for a multi-step monthly calculation. She needs the operation carried out reliably and is deciding whether the assistant should answer in prose or produce something more exact.

Anthropic's September 29, 2025 article points toward code. It says the Claude Agent SDK excels at code generation, and it describes code as "precise, composable, and infinitely reusable." In Anthropic's view, those qualities make code an ideal output for agents that need to perform complex operations reliably. The article gives developers a question to ask while building agents: "which tasks would benefit from being expressed as code?" Anthropic says the answer often unlocks significant capabilities. The developer can apply that question to each step of her monthly process and have the agent generate code for the steps that would benefit.